Summer is over, and a youth camp operator has removed Claude from dozens of seasonal Slack channels. Its internal list still shows those channels as users of the shared "camp staff" package, because the list drops a row only when it sees a detach record.

The package is a Claude Tag Bundle, and the detach record is `ccr_agent_proxy_profile_unbound` in the Activity Feed. Removing a channel also detaches its Bundles, but no event is recorded for each Bundle. The feed shows `ccr_agent_deleted` for the removal.

The fix is a second handler. On `ccr_agent_deleted`, the developer reads the agent ID from `agent_id` and clears every row whose attachment had that ID in `scope_id`. The Claude Tag API behind these changes is in beta and limited to Claude Enterprise organizations.